A game studio's bug triage dashboard lists some agent actions as "in progress" days after they finished. The developer matched every result on one ID field, which worked for only some of them.

Claude Managed Agents emits three kinds of tool call events, and each has its own closing event and ID field. A custom tool call, `agent.custom_tool_use`, ends with `user.custom_tool_result`. A built-in `agent.tool_use` ends with `agent.tool_result`. An MCP server call, `agent.mcp_tool_use`, ends with `agent.mcp_tool_result`. In Python:

```python
match event.type:
    case "agent.custom_tool_use" | "agent.tool_use" | "agent.mcp_tool_use":
        calls[event.id] = event
    case "user.custom_tool_result":
        states[event.custom_tool_use_id] = "closed"
    case "agent.tool_result":
        states[event.tool_use_id] = "closed"
    case "agent.mcp_tool_result":
        states[event.mcp_tool_use_id] = "closed"
```

The matching fields are `custom_tool_use_id`, `tool_use_id` and `mcp_tool_use_id`, in that order. These events come from the SDK's beta sessions stream and history.